Marcus produces a podcast from panel discussions held on Zoom. He needs ordinary video, audio and transcript files that an editor can open, and he is unsure whether his meeting bot should capture the streams itself or leave that to Zoom.

The Zoom plugin's Meeting SDK bot guide for Linux ties the choice to the output wanted. It recommends the cloud recording path when the desired result is Zoom-hosted MP4, M4A or transcript files. The other path gives the bot raw PCM audio and YUV video that it owns. There, `StartRawRecording()` does not create a file; it only enables access to raw audio and video streams, and persisting them is the developer's job, for example by encoding PCM to WAV or FLAC and transcoding YUV420 to MP4 with FFmpeg. Marcus wants finished files, so cloud recording is the path that fits.